When one purchase in Arfiti needs a ledger account, whether it is a line on a supplier bill or a card charge posted by the bank agent, the choice is made from the records in a set order of authority. A client rule ranks highest, and the vendor default follows it. In the Arfiti plugin on the Claude marketplace, the skill that makes this choice is arfiti-account-choice.